Only an exact match earns credit in Anthropic's evaluation of Claude ticket routing. If a test case expects `Order Tracking`, a prediction of `Order Tracking` with stray spaces around it passes, since whitespace is trimmed, while `Refund/Exchange` fails. The expected label comes from the test cases through a parameter that PHP calls `$actualIntent`, that TypeScript, C#, Go and Java call `actualIntent`, and that Python calls `actual_intent`.

```python
correct = actual_intent.strip() == intent.strip()
```